**Q: Can the hiring screener factor in salary history, criminal records or culture fit?**

The hiring-screener skill in Anthropic's small-business plugin lists signals of all three kinds as off-limits for scoring, ranking or comment. Current or prior salary is out because, according to the skill's fair-screening reference, it perpetuates existing pay gaps and is unlawful to ask about in many states. Arrest records, and convictions unrelated to the role, are out because they are heavily regulated; the reference says the owner's counsel handles that area, not the skill. "Culture fit," "vibe" and "seems like one of us" are excluded because the reference describes them as the place where unexamined preference hides.